A logistics software company runs one Claude Platform workspace for a freight customer. The customer is staying, but its record is being replaced with a fresh one. The developer looks for a setting to point the existing workspace at the new record and can't find one.

No such setting exists. The record is a user profile, identified by a `uprof_` ID, and a workspace's attached user profile can't be changed. Files and other data don't move between workspaces either.

The working path starts with a new workspace set up for the customer's new user profile, and the customer's requests are moved over to it. After that comes the old side: take what is still needed out of the old workspace, delete anything that has to be erased, archive it, and delete the old profile. Moving traffic first matters because archiving stops all requests through the old workspace and is irreversible.